**Moving an app integration to another workspace**

*I'm setting up App Attest for Claude for Foundation Models and figured I'd pick any workspace for now, then switch billing over later. Fine?*

Choose carefully now, because the selection is fixed. An app integration is the Claude Console registration that lets your app authenticate through Apple's App Attest with this beta Swift package. It belongs to a single workspace, picked from the **Workspace** dropdown menu during creation. That workspace is billed for the app's usage, and you can't reassign the integration afterward. Check one setting before you commit: App Attest does not work in a workspace where Anthropic Human Review is turned off.